**First time connecting Azure to the Claude Console. I clicked through Connect workload and left the Token issuer dropdown alone. Was that fine?**

Only if your tokens are v1.0, because the selector defaults to v1. In the **Connect workload** wizard for Workload Identity Federation, the **Token issuer** setting has to agree with the version of the tokens that Microsoft Entra ID gives your workload:

- v1.0 tokens: **v1 (sts.windows.net)**
- v2.0 tokens: **v2.0 (login.microsoftonline.com)**

Decode a sample token and look at its `ver` claim to see which applies. If your Claude API audience app registration sets `api.requestedAccessTokenVersion: 2`, the tokens are v2.0 and the default was the wrong choice. The v1 default is there for tenants whose existing registrations emit v1.0 tokens.